A build engineer at a game publisher maintains a script that prepares the company's Claude API organization. The script should print the identity federation rules already in place and then add a new one. She needs the two requests.

Federation rules belong to workload identity federation (WIF), and the Claude API manages them through one collection path under the organization endpoints:

```
GET  /v1/organizations/federation_rules
POST /v1/organizations/federation_rules
```

List Federation Rules is the `GET` request, and Create Federation Rule is the `POST` request. No rule ID appears in either path. Her script must authenticate both with an OAuth access token that has the `org:admin` scope, since Admin API keys are not accepted on these endpoints. That token comes from running `ant auth login --scope org:admin` or from a workload identity federation rule.